The skill-installer in legal-builder-hub, a plugin in Anthropic's claude-for-legal repository, checks a community skill's `last_verified` date against its `freshness_window` before executing. `last_verified` is when the author last confirmed the bundled references were current, and `freshness_window` is how long that confirmation holds. If the skill is past the window, the installer surfaces a warning before running. The hub's auto-updater also reads `last_verified` and treats a stale date as a re-verification trigger even when the git SHA hasn't changed.